PocketSmith Complete Access, a connector linking Claude to the PocketSmith personal finance software, offers a way to move from a conversation into PocketSmith itself. The user describes the report that they need to see in PocketSmith. In return they get a deep link, meaning a link that leads to that exact report in PocketSmith. The Claude marketplace listing calls this feature "Seamlessly jump to PocketSmith".